**Q: I want to roll out improved instructions to my Opus 5.6 support bot today, but hundreds of chats are still open. I assume I can swap the system prompt for all of them at once?**

That assumption is risky. With Claude Opus 5.6, editing the system prompt in the middle of a conversation can fail the prefix check, and the Claude API then returns a 400 error.

Split the rollout by conversation state. Chats that begin after the deploy get the revised system prompt. Chats that are already open keep their original system prompt unchanged, and you deliver the extra instructions to them by adding a new message to the conversation.